**Invoiced billing's effect on an app, area by area**

Invoiced billing (Anthropic invoices for API usage, no prepaid credits) leaves the testing stage of a Linked billing app unchanged. Past that stage, three areas differ:

- **Publishing:** Anthropic doesn't review the app, so it is live once published.
- **Requirements:** No domain proof or homepage is needed, and the redirect URI rule doesn't apply. Client authentication is still required.
- **Live changes:** They save with no domain check, confirmation or review.

Linked billing is part of the Claude Platform OAuth beta.